Commands running in a cloud session on a Claude Code self-hosted runner can call the model through `claude -p`, acting as the session's owner, once the operator opts in. Consider the effects first: usage credits may be billed with no prompt, the calls don't appear in the session's record, and separating one person's access from another's takes separate Unix users for their sessions. The opt-in is `--nested-model-access` or `SELF_HOSTED_RUNNER_NESTED_MODEL_ACCESS`, from Claude Code v2.1.327, together with a `--nested-model-allow` list. It is part of the self-hosted environments public beta for Team and Enterprise plans.